**Example: requests from one account, EFS bucket in another**

Picture a company serving Claude on Amazon Bedrock that sends its customers' traffic from account A and decides to hold an end customer's Enterprise Frontier Safeguards (EFS) bucket itself, creating it in account B. The transcripts in that bucket may arrive without the company's system prompt and tool definitions. To avoid that gap, the company creates the S3 bucket in account A. The setting at work is the bucket's account, which should match the one sending the requests whenever the platform is the holder.